Whether Microsoft stands behind the Claude marketplace extension that controls PowerPoint on macOS has a direct answer in the extension's own description: "It is not affiliated with or endorsed by Microsoft Corporation." The application being controlled is Microsoft PowerPoint, yet that does not make the extension a Microsoft-endorsed one. This disclaimer applies to the extension named PowerPoint (By Anthropic).